A museum curator returns from a conference to learn that a loan was approved, that people discussed her exhibition in a thread, and that a floor plan she was waiting for is finished. Nothing asks her to act, yet she needs to know all of it.

The digest skill in Anthropic's Enterprise Search plugin has Claude sort activity into four categories. Besides Action Items, there are three that fit her news.

Decisions are conclusions reached in threads or emails, approvals or rejections, and policy or direction changes. The approved loan belongs here.

Mentions are times the user was mentioned or referenced, and discussions about the user's projects or areas, like the exhibition thread.

Updates are status changes on projects the user follows, document updates in the user's domain, and completed items the user was waiting on, like the floor plan.